Before a new hire's first day, six jobs need doing. A welcome email goes out with the start date, time and logistics. Accounts are set up for email, Slack and the tools the role uses, and a laptop, monitor and peripherals are ordered. The person is added to the team calendar and recurring meetings, an onboarding buddy is assigned, and a desk or remote setup instructions are prepared. These tasks make up the pre-start checklist in the output template of `/onboarding`, a skill in the `human-resources` plugin of Anthropic's anthropics/knowledge-work-plugins repository on GitHub.